A UI designer is sketching the status indicator for automatic recaps in a tutoring company's Windows app. She asks the engineers how many conditions the indicator must show, and what to display when recaps aren't available at all.

Smart Summary, Zoom's AI-generated meeting summary feature, reports its state through four callbacks in the Zoom Meeting SDK for Windows. They are `onSmartSummaryStateNotSupported()`, `onSmartSummaryStateSupportedButDisabled`, `onSmartSummaryStateEnabledButNotStarted` and `onSmartSummaryStateStarted`, so her indicator needs four looks.

The unavailable case is `onSmartSummaryStateNotSupported()`. As the Zoom plugin in Anthropic's knowledge-work-plugins repository describes it, the meeting doesn't support smart summary, and the account may not have the feature enabled:

```cpp
void onSmartSummaryStateNotSupported() override {
    // Meeting doesn't support smart summary
    // Account may not have the feature enabled
}
```

This callback takes no arguments, while the other three each pass a handler pointer. The account setting is a possible cause, so her message can suggest it without stating it as certain.